Enterprise Frontier Safeguards (EFS), the beta Zero Data Retention offering for eligible organizations that use Claude's most capable models, does not include workspaces on Anthropic-managed storage. EFS sends Sealed Safety Data, meaning encrypted copies of prompts and responses, to a bucket in the customer's own cloud account. For a workspace on Anthropic-managed storage, Anthropic stores that data, which is why the workspace isn't on EFS.